Speaking a prompt instead of typing it works in both of the text inputs described here for Claude Code's agent view, the research-preview screen that `claude agents` opens for background sessions. A person can dictate a new task into the dispatch input, or dictate an answer to a session into the peek panel's reply input. Claude Code v2.1.145 was the release that added this voice dictation support.